Adapting the user experience during a live event depends, in one Zoom Video SDK Flutter design, on two inputs: live stream/session status and quality telemetry. The mobile client that uses them is kept lightweight. This design is the event companion app, one of four high-level scenarios in the Video SDK Flutter guide of the partner-built Zoom plugin for Claude in `anthropics/knowledge-work-plugins`.